**Seeing what a delegated agent actually did**

A research assistant built by Amara hands parts of its work to helper agents, and one final summary contains a wrong figure. She wants to read the helper's own messages to find where the mistake began. These helpers are subagents, agents spawned during a session, and the Claude Agent SDK for Python can read their transcripts.

Version 0.1.60 added two session helpers for this purpose: `list_subagents()` and `get_subagent_messages()`. Amara lists the subagents with the first and inspects the message chain of the suspect one with the second.

She should do this before cleaning up. The same version changed `delete_session()` so that it also removed the sibling subagent transcript directory along with the session file, matching TypeScript SDK behavior. On 0.1.60 or later, deleting the session takes the subagent transcripts with it.